**Where a trial forecast's configuration comes from**

Before the probability of technical success can be estimated for a registered clinical trial, the later steps have to be told about the trial, the indication, the report and the model. A person could write that configuration by hand. In Anthropic's Clinical Trial Forecast skill (anthropics/life-sciences on GitHub), Claude produces it instead, as `project.json`, covering a single trial. The instructions for doing so are in the prompt `clinical-trial-forecast/prompts/forecast_scope.md`.